**Q: My understanding is that the computer-use-best-practices quickstart in Anthropic's claude-quickstarts repo always drives the desktop, so I can't use it for web-only tasks. Is that so?**

No, it has a browser-only mode. Setting the environment variable `CU_ENABLE_COMPUTER_USE_TOOLS=false` in front of the run command disables the `computer` tool, which handles screen, mouse and keyboard control, entirely. The README suggests this for times when you do not want the agent touching your desktop, and gives this example:

```bash
CU_ENABLE_COMPUTER_USE_TOOLS=false python -m computer_use \
  "Navigate to https://en.wikipedia.org/wiki/Special:Random three times, \
   take a screenshot each time, then summarize what you saw."
```

The run still starts as an interactive session through `python -m computer_use`; the variable changes which tools the model is offered.